An engineer at a property management firm is sketching a nightly job to clean up claude.ai attachments that broke company rules. She would prefer that such files never land at all.

File checks, a Claude Enterprise beta that some organizations can't use, decide at upload time. With **Check files** and **Enforce verdicts** on, outside shadow mode and inside the rollout percentage, a covered upload runs this way:

1. Anthropic compares the file with the organization's size limit. By default, an oversized file is refused.
2. It reads the sensitivity labels.
3. It sends a request, the file frame, to her AI security server while the upload waits.
4. Her server answers within the **File verdict timeout (ms)** she set.

An `allow` lets the file continue normally. A `deny` refuses that upload, which Anthropic neither stores nor passes to Claude.